# The life of an organization library submission in the Compliance API

Members of an organization can submit their own skills or plugins for publication into the organization library. The Compliance API activity feed, `GET /v1/compliance/activities`, follows such a submission through three activity types that share one key, `library_submission_id`.

The first is `org_library_submission_created`. It states what was offered: `source_kind` is "plugin", "skill" or "unspecified", `source_plugin_id` identifies the member's own skill or plugin, and `source_plugin_version_id` pins the exact version submitted. A submission may propose a new library entry or a change to one that already exists. The optional `updates_published_plugin_id` separates the two cases: it names the existing entry to be updated and is unset when the entry is new.

The outcome appears in a separate activity. Any decision, along with whether a reviewer made it, is recorded as `org_library_submission_resolved` under the same `library_submission_id`. This type covers acceptance, denial, and an accepted submission finishing publication. Its `decision` is "accepted", "denied" or "unspecified". The marketplace that received the submission is in `destination_marketplace_id`, which is empty on a denial, and `source_plugin_version_id` here means the exact version that was decided on.

A submission can also end with no decision. When a pending submission is withdrawn before any reviewer has decided on it, the feed records `org_library_submission_withdrawn`. That activity carries `library_submission_id`, `source_kind` with the same three values, `source_plugin_id`, and a `reason` of "requester", "source_removed" or "unspecified".